Not every place a URL shows up makes it retrievable on Claude Platform. If the only mention is in text Claude generated, in the system prompt, or in what a server-side tool such as tool search, code execution, or the MCP connector returned, the address stays off limits. A developer who wants a system-prompt link fetched has to put the same link into a user message too. These limits belong to URL validation, the security check applied by the web fetch tool (`web_fetch`).